Fable and Mythos models are covered by Claude for Foundation Models, the Swift package in beta that makes Claude a server-side language model for Apple's Foundation Models framework. On the Fable side, the supported IDs are `claude-fable-5-2`, `claude-fable-5-1` and `claude-fable-5`. On the Mythos side, they are `claude-mythos-5-2`, `claude-mythos-5-1`, `claude-mythos-5` and `claude-mythos-preview`. The package supports a set of Opus, Sonnet and Haiku models too.